**The four pilot decisions for Claude Desktop on 3P**

Four decisions affect a pilot of Claude Desktop on 3P (a third-party provider) the most: which provider to use, how configuration reaches devices, how users authenticate to the provider, and what users can import. The provider options are Amazon Bedrock, Google Cloud's Agent Platform, Microsoft Foundry, and the organization's own LLM gateway. Compare them on existing cloud agreements and identity setup, who processes conversation data, native web search, data residency options, and public sector needs. For import, the choice is between open import and setting `allowedOrganizationUuids` to the organization's ID.